Late on a weekday, Father Emeka, who looks after the website for a parish and its community hall rentals, gets stuck while setting up a marketing plugin in Claude. He wants written instructions first and a person to contact if those fall short. The plugin is Ploy, an AI marketing platform, and its Claude marketplace listing gives both under "More Info". The documentation is at https://docs.ploy.ai/, and support is reached at support@ploy.ai, which the listing provides as a direct link. Both addresses are on Ploy's own ploy.ai domain. Father Emeka can read the documentation at docs.ploy.ai and then write to support@ploy.ai if his question remains. The listing also notes that a Ploy account must be connected to get started.